Org reports is the Claude Academy feature that shows an organization its members' course activity. The report and its CSV download list which courses members enrolled in, their status, their email address or Claude account ID, and the dates they enrolled, finished, and earned a badge. What members asked Claude in Academy is not shown. Quiz scores, quiz attempts, and time spent are left out as well.